A team lead, Marcus, asks a new hire to look over a broken Android help desk screen and wants the checks done in a fixed sequence so that nothing gets skipped. The Contact Center Android 5-Minute Preflight Runbook, part of the Zoom plugin in Anthropic's knowledge-work-plugins repository, supplies such a sequence for Zoom Contact Center integrations. Its checks run in this order:

1. Confirm the integration surface.
2. Confirm the required credentials.
3. Confirm the lifecycle order.
4. Confirm event and state handling.
5. Confirm cleanup and upgrade posture.
6. Run the quick probes.
7. Apply the fast decision tree.

The runbook is intended for use before deep debugging, so the new hire works through all seven steps first and opens a longer investigation afterward if the fault remains.